**Q: Analyst writes spec, designer interprets it. Does that handoff survive in an AI-native process?**

Not at the AI-native end of the spectrum. In the Design stage of the AI-native software development lifecycle (SDLC), as Claude Academy's playbook describes it, requirements and design are compressed into a single working session with an agent. The traditional arrangement, where analysts write a spec and designers then parse it, gives way to that one session. The agent is guided by your standards, which are encoded as skills and versioned in Git. Most organizations fall somewhere between the traditional approach and this Claude-supported one, and humans stay accountable for every decision that requires judgment.